A scheduled job at a solar installer asks Claude to summarize new field reports every half hour. Each run starts with the same long equipment reference, already marked with `"cache_control": {"type": "ephemeral"}`. The engineer wants the stored reference kept for an hour so that it spans the gap between runs.

Claude's prompt caching offers a 1-hour TTL, the time to live of a cached prompt prefix. It is requested by adding `"ttl": "1h"` to the marker, which then reads `"cache_control": {"type": "ephemeral", "ttl": "1h"}`. The type remains `ephemeral`, and the marker still belongs on the last block of the unchanging prefix. In the raw HTTP body sent to `/v1/messages`, the job looks like this:

```json
{
  "model": "claude-opus-5-6",
  "max_tokens": 16000,
  "system": [
    {"type": "text", "text": "<equipment reference...>", "cache_control": {"type": "ephemeral", "ttl": "1h"}}
  ],
  "messages": [{"role": "user", "content": "Summarize the key points"}]
}
```